Every question sent to an airline's baggage-policy assistant reuses the same long policy text. The developer is comparing models to replace Claude Opus 4.8 and has one spreadsheet cell, set to 0.10, for the price of reused text.

That cell needs a value per model. With prompt caching, a cache read is billed as a share of the model's base input price, and the share varies:

- **10%**, the standard rate: Claude Opus 4.8
- **5%:** Claude Opus 5.6, Claude Opus 5.5, Claude Sonnet 5.6, Claude Sonnet 5.5
- **2.5%:** Claude Fable 5.2, Claude Fable 5.1, Claude Mythos 5.2, Claude Mythos 5.1

Per million tokens read, Claude Opus 4.8 costs $0.50 (10% of $5). Claude Opus 5.6 comes to $0.20 (5% of $4), Claude Fable 5.2 also to $0.20 (2.5% of $8), and Claude Sonnet 5.6 to $0.10 (5% of $2).